**Q: Is there a command to make Claude answer visually? I wanted a recipe card and got a paragraph.**

You don't need a special command. Claude decides from your question whether a visual response is appropriate, so asking naturally is normally enough. When you get text but wanted a visual, try rephrasing to ask for what you need. "Show me a recipe for chocolate chip cookies" is a better request for this than "Do you know any chocolate chip cookie recipes?"

If rewording doesn't help, check the conditions for recipe cards. They require web search to be enabled and appear on web and desktop only, while Claude for iOS and Android provides recipes as text.